**Reusing your sandbox setup knowledge for memory**

A team that has already readied workers for memory in self-hosted sandboxes knows the steps that a self-hosted Claude Managed Agents server asks for, because the workers are prepared in the same way. The reason the preparation matters is that the syncing job falls to those workers. Include it in the migration plan for any agent that uses memory stores.